Claude for Excel, Claude for PowerPoint, Claude for Word, and Claude for Outlook are the four parts of Claude for Microsoft 365, Anthropic's product that brings Claude into those Microsoft apps. All four are generally available, and Anthropic offers them on all paid Claude plans. The availability statement covers the four apps together and makes no distinction between one paid plan and another.